**Prompt injection screening in Claude Code auto mode**

Prompt injection screening is an auto mode feature that Anthropic described for Claude Code in August 2026. When Claude pulls content from external sources, like web pages, file contents, or tool outputs, an API-side probe checks that content for attempts to hijack Claude's behavior. If something looks like an injection attempt, a warning is added to Claude's context before the result is shared with the user. Auto mode is the mode in which a classifier reviews tool calls instead of prompting for approval.